Prefix check coverage varies by model, which matters when Messages API code moves to Claude Sonnet 5.6. The check rejects a request by default if anything before a returned thinking block has changed. Claude Sonnet 5, Sonnet 4.6, Sonnet 4.5, Sonnet 4 and Haiku 4.5 never run it. Claude Sonnet 5.5 and Haiku 5.5 might accept a request that Sonnet 5.6 refuses. History-editing code can thus work on any of these models and still fail after the switch.